# A support ticket, answered: "I linked my profile and nothing changed"

A platform built on the Claude API received this message from a security team approved for Anthropic's Cyber Verification Program. The team had used an enrollment link to connect its user profile (the record that identifies its traffic on the platform) to its Anthropic organization.

> I clicked **Link profile** and saw **Profile linked**, but I never came back to your app, and your dashboard looks the same. Did it work?

**The reply**

> Staying in the Verification Portal is normal, because it doesn't redirect to us. Anthropic also doesn't notify us when you link, and your profile has no "linked" field that we can read. You can confirm the link yourself: open **Linked accounts** in the portal and look for the profile.
>
> One step may remain. Linking approves nothing; it lets programs your organization is approved for apply to requests carrying your profile's ID. Cyber Verification Program access levels work differently. You turn them on for each linked profile on the program's page in the portal, and a level applies only where Anthropic allows it for our platform.

**Internal note for the next agent**

Retrieve the user profile and read `programs`. Seeing a `cyber` key proves nothing, since each profile has all the keys. The program applies when the value is an object whose `status` is `active`; an object for a program that doesn't apply shows `pending` or `rejected`.

The ticket also exposed a product gap: the screen that hands out the link should ask customers to return once they finish in the portal.